A cheaper model answer can still make a job more expensive if it has to be rerun or takes longer to fix. That point comes from Carl Bennett, CIO of Deloitte Consulting LLP, in Anthropic's article "How to evaluate new models: four best practices from six teams." It explains why the time people spend on review and correction of model output is counted by Deloitte when it assesses what a model's work costs.